At month end, an accountant named Farida finds a Pine Labs payout on the company's bank statement and must explain which sales produced it. The statement gives her an amount and the transfer's reference, the UTR.

Pine Labs Payments Assistant, which connects Claude to a Pine Labs merchant account, tracks settlements. It checks settlement status, settlement amounts and which transactions make up a given payout. There are two ways to look a settlement up: by UTR or across a date range. Farida gives Claude the UTR and asks which transactions belong to that payout. To cover the whole month, she asks for settlements across those dates instead. The settlement tools are read-only, so they retrieve and explain the data without altering it.